`AllStreaming` pairs with `client.Beta.Messages.NewToolRunnerStreaming`, the Go SDK's dedicated constructor for Claude's streaming tool runner (beta). The constructor takes the place of `NewToolRunner`, and `runner.AllStreaming(ctx)` then yields the event stream of one API call per outer iteration. Below, `calculateSum` is a tool defined earlier in the program.

```go
runner := client.Beta.Messages.NewToolRunnerStreaming(
	[]anthropic.BetaTool{calculateSum},
	anthropic.BetaToolRunnerParams{
		BetaMessageNewParams: anthropic.BetaMessageNewParams{
			Model:     anthropic.ModelClaudeOpus5_6,
			MaxTokens: 1024,
			Messages: []anthropic.BetaMessageParam{
				anthropic.NewBetaUserMessage(anthropic.NewBetaTextBlock("What is 15 + 27?")),
			},
		},
	},
)
```